**Organization instructions** on the **Config** page of Claude for Government gained a view of the lines and words that change, in release 2026.12.11.1. The view appeared while editing and in **Preview impact**. The same release added **Input tokens** and **Output tokens** columns to the tables on the tenant portal's Analytics page.